The Description-Discernment loop is the refinement tool that Claude Academy's AI Fluency for Educators course uses for teaching materials. It joins two parts of the 4D framework, whose other parts are Delegation and Diligence, and improves a material through meaningful iteration. In the loop, the educator does more than accept or reject what the AI suggests. The educator explains why each suggestion works or doesn't work for the specific students being taught.